Eleven rows hold a lead's details in a two-column Field/Detail table: work email, personal email (if revealed), direct, mobile and corporate phone, location as city, state and country, LinkedIn URL, company domain, company revenue as a range, total funding raised, and company HQ. Two header lines come above the table:

```
**[Full Name]** | [Title]
[Company Name] · [Industry] · [Employee Count] employees
```

Together these make up the contact card template that Claude fills in at Step 4 of the Apollo plugin's enrich-lead skill.